**My Managed Agents agent handles stuff where mistakes are expensive. I'm nervous about flipping everyone to a new prompt at once. Any gentler way?**

Yes. For higher-stakes agents, send only a fraction of traffic to the new version, compare its results with the current one, and promote fully once you are satisfied. Each session chooses its version when it is created, through `agent={"type": "agent", "id": AGENT_ID, "version": version}` on `client.beta.sessions.create` in the Anthropic Python SDK. Your callers can therefore pass the new number for some sessions and the established number for the rest.

Used this way, agent versioning works effectively as a feature flag. If the new version underperforms, point that slice back at the old number, which requires no deploy.